Testing a new Claude Skill starts in a new conversation. The user asks for the task the way they normally would, for example "draft this week's team update from these notes". Two checks follow. The first is whether Claude's thinking shows "Reading [your skill's name]". The second is whether the result lines up with the example that was pasted into the skill.